Members of a gym chain chat with a workout coach built on the Claude API. Months ago a developer added a line at the top of its instructions with the current time and a tracing ID, to make debugging easier. Now the finance team wants a breakdown of the spend.

A cost profile drawn from code examines the prefix, meaning the system prompt and the tool schemas. It asks two questions. How large are they? Is anything dynamic, such as a timestamp or a request ID, interpolated into them? For the coach, the developer opens the function that assembles the request, records the size of the system prompt and the schemas, and lists the time and the tracing ID as dynamic values.

No usage report shows what is interpolated into a prompt, so this check applies even to teams with Usage and Cost Analytics API access.